**When a request can't stay open for 60 minutes**

Some applications can't let a single request run for a full 60 minutes, yet they need a response that takes a long time to produce. The answer is to have the turn pause sooner and finish in further requests, using the resumption token from each pause. In the Resumable Messages beta on the Claude API, the setting to shorten for this purpose is the server timeout, whose matching stop reason is `server_timeout`.